**Using Claude Opus 5 on Amazon Bedrock from Python. Thinking is supposedly on, but I see no reasoning text. How do I get it to show?**

Current Claude models such as Claude Opus 5 and Claude Sonnet 5 omit the reasoning text unless you request it, even though adaptive thinking (where Claude decides how much to reason per request) is on by default. Set `display` to `summarized` in the thinking configuration:

```python
additional_model_fields["thinking"] = {
    "type": "adaptive",
    "display": "summarized"
}
```

With that setting you can read the reasoning content next to the final text. If safety systems flag the thinking, you'll receive an encrypted `redactedContent` field in place of readable reasoning.